Cache diagnostics is the Claude Platform feature for finding out why a request missed the prompt cache. It complements prompt caching, the Claude API feature controlled with `cache_control`, by addressing the case where a request did not hit the cache. Anthropic gives cache diagnostics its own documentation page, which is also where to check whether a beta header is needed.